Joy is a junior designer at a nonprofit on Claude's Team plan. She has no administrative role, but she wants to teach Claude the charity's brand, try it with two colleagues, and eventually have all staff use it.

Most of that she can do alone with a design system, Claude's reusable record of a brand's colors, type and components. Anyone with access to the feature can create a design system, use it and share it with specific people, so Joy can build one and share it with her two testers. Two steps are beyond her role: sharing it with the whole organization and making it the default both take an owner of the organization. Once the trial goes well, she asks an owner to do those. Design systems are in beta on Pro, Max, Ultra, Team and Enterprise plans, not on Free.